Two colleagues at a logistics company compare notes and find that Claude Code can do things on Jonah's laptop that it can't do on Mei's. Mei has been guessing at what is enabled by trying tasks one after another and watching which ones fail.

The exact tool set in Claude Code depends on provider, platform, and settings, so two installations can differ. To see what's loaded in a running session, Mei can ask Claude directly:

```text
What tools do you have access to?
```

Claude replies with a conversational summary. That is enough for a general picture, but not for exact names of tools that come from MCP servers, the external servers that add custom tools. For those exact MCP tool names, she runs `/mcp`.